Claude's 5-minute default prompt cache is also the right setting when gaps over an hour are common. The threshold, valid for any Claude model, is that about 60% or more of the pauses longer than 5 minutes also extend past an hour. A gap of that length expires the 5-minute and the 1-hour cache alike, and the 1-hour setting then has to write the prefix again at 2x the input price rather than 1.25x.